A gym owner is opening a new group exercise room soon and has no emails, posts or web text ready. Her two marketing staff say the material would take weeks, and she looks for evidence that it could go faster.

One example comes from YMCA South Australia's Claude case study. When a new fitness studio launched at one of its recreation centres, Claude produced email sequences, social media content, a marketing plan with competitor analysis, and website copy within days. That work would normally have taken the marketing team weeks. The case study says it was delivered at a quality that needed minimal revision, which freed the team to focus on the launch itself instead of content production.